**Q: What's inside the Contact Manager for GoHighLevel plugin?**

It includes one connector and seven skills. The connector is called Makebox Ghl, and it connects to `mcp.makebox.ai`. The seven skills in this MakeBox AI plugin from the Claude marketplace are:

- `add-contacts`
- `change-many-contacts`
- `contact-card`
- `fill-empty-fields`
- `find-contacts`
- `find-duplicates`
- `more-gohighlevel-tools`

The first six each handle one kind of contact task in GoHighLevel: adding contacts, changing tags and fields, viewing one contact, filling gaps, searching, and finding duplicates. The seventh, `more-gohighlevel-tools`, is for reading or changing the parts of GoHighLevel other than contacts.